Steps walked in the morning plus steps walked in the evening: a Java fitness coaching app computes that total for Claude, and the developer's first draft returns the raw `double` from the function.

In the Claude Java SDK's beta tool runner, the helper that runs tools and sends their results back to Claude, a `BetaRunnableTool` function returns a `BetaToolResultBlockParam.Content`. Text is wrapped with `BetaToolResultBlockParam.Content.ofString(...)`. A number has to become a string first, and `String.valueOf` does that conversion.

```java
// CalculateSum has two public double fields, a and b.
BetaRunnableTool calculateSum = BetaRunnableTool.of(
    CalculateSum.class,
    input -> BetaToolResultBlockParam.Content.ofString(
        String.valueOf(input.a + input.b)));
```

Structured data follows the same rule. If the app later returns a JSON object with steps and distance, it encodes the object as a string and passes that string to `ofString`.